The timeliness assessment is one part of the Quality Assessment Framework in `/explore-data`, the dataset profiling skill of the data analyst plugin in Anthropic's knowledge-work-plugins repository. It consists of four questions asked about a table. When was it last updated? What is the expected update frequency? Is there a lag between event time and load time? Are there gaps in the time series?